Before writing any application code, the developer of a city-council meeting digest wants to try her summarizing agent from a terminal. She has already created the agent and its environment in Claude Managed Agents; both must exist before a session can start.

The `ant` CLI starts the session in one command that takes the two IDs and a title:

```bash
ant beta:sessions create \
  --agent agent_011CYm1BLqPXpQRk5khsSXrs \
  --environment-id env_01595EKxaaTTGwwY3kyXdtbs \
  --title "Summarization task"
```

JSON comes back with the session's `id`, such as `session_01JZCh78XvmxJjiXVy3oSi7K`, and a `status`, such as `"running"`. She keeps that `id`, because the commands that send messages and list events take it as `--session-id`. If she created the resources with `ant apply`, the agent and environment IDs are in `claude-lock.json`.